A photographer's shoot-planning app asks Claude about conditions in Paris, and its developer, who assembles requests by hand, is unsure how to pass the forecast back.

With thinking on the Claude API, the follow-up request lists the question, the whole assistant message, and a user message holding the result:

```json
{
  "messages": [
    { "role": "user", "content": "What's the weather in Paris?" },
    {
      "role": "assistant",
      "content": [
        {
          "type": "thinking",
          "thinking": "",
          "signature": "EqMBCkYICxIM..."
        },
        {
          "type": "tool_use",
          "id": "toolu_01CswdEQBMshySk6Y9DFKrfq",
          "name": "get_weather",
          "input": { "location": "Paris" }
        }
      ]
    },
    {
      "role": "user",
      "content": [
        {
          "type": "tool_result",
          "tool_use_id": "toolu_01CswdEQBMshySk6Y9DFKrfq",
          "content": "20°C, sunny"
        }
      ]
    }
  ]
}
```

The `thinking` block goes back with its `signature` even though its text is empty. The `tool_use_id` repeats the `id` of the `tool_use` block. A developer who prefers not to manage this can use the tool runner, which returns the blocks automatically.